**New here. What goes inside `configs` on Claude's browser toolset? A list of tools?**

It's an object, and its keys are member names such as `navigate` or `read_network`. For `browser_toolset_20260801`, each member's value accepts two fields:

- `enabled` controls whether the member is offered to Claude. It defaults to `true`, except for `javascript_exec`, `file_upload`, `read_console` and `read_network`, which default to `false`.
- `defer_loading` controls whether the toolset's definition is deferred for tool search. It defaults to `false` and must resolve to the same value on every enabled member.

Write only the changes, since any member you omit keeps its default:

```json
{
  "type": "browser_toolset_20260801",
  "configs": {"read_network": {"enabled": true}}
}
```